**Checklist: controlling MCP servers, plugins and channels in Claude Code**

Claude Code can be extended through MCP servers, claude.ai connectors, plugins and channels. Each route has its own settings key, and the keys differ in who may set them. Some work in any settings file (user, project, local or managed). Others work only in managed settings, which the organization deploys.

**Open to any settings file**

- A specific MCP server must not run: list it in `deniedMcpServers`, identified by URL, command, or name.
- Claude Code should not fetch claude.ai connectors: turn them off with `disableClaudeAiConnectors`.

A developer or a project maintainer can set these two without involving an administrator.

**Managed settings only**

- A plugin marketplace source should be unavailable to the organization: use `blockedMarketplaces`.
- Plugins that install by running a marketplace-declared command should be stopped: use `disableCommandPluginSources`.
- The organization wants to use channels: allow them with `channelsEnabled`.
- MCP servers get added in the desktop app: `desktopMcpServersListScope` determines where the managed MCP lists apply to those servers.

Consider a project lead who wants to block one MCP server and one plugin marketplace. The server can be denied in the project's `.claude/settings.json` right away. The marketplace block is outside the scope of that file, so it has to be requested from whoever deploys the managed settings.